**Q: I installed the MCP tunnel stack for Claude Enterprise on our Kubernetes cluster a while back using Helm. How do I tell which release I'm on?**

Run this command:

```bash
helm list -n mcp-tunnel
```

For an install made with `helm`, the output shows the chart version, and that number identifies your release. Anthropic lists each release of the Claude Enterprise MCP tunnel stack under its Helm chart version, so a chart version of `3.0.0` means you are running release 3.0.0. Keep that number separate from the image versions, which follow their own numbering. Release 3.0.0, for example, pairs chart `tunnel` version `3.0.0` with the proxy image `tunnel-gateway` at `v1.0.0` and the tunnel client image `tunnel-client` at `v0.4.9`.